A freelance infrastructure consultant in Osaka has clients spread across three big cloud providers. Each has asked him how to use Claude on the platform it already pays for, and he would like to hear from the providers' own staff in Japanese.

Three cloud partner sessions on the Code with Claude Tokyo agenda matched his list, each presented in Japanese. AWS had a workshop, "AI with Claude on AWS: From code to orchestration", at 13:30–14:15 with Kazuya Iwami. Microsoft's workshop, "Build AI agents using Claude in Microsoft Foundry", was set for 15:30–16:15 with Madoka Chiyoda and Nobu Tanahashi. Google Cloud had a breakout-stage session instead of a workshop: "Building with Claude on Google Cloud", at 16:05–16:35, with Ivan Nardini and Kaz Sato. The Microsoft and Google Cloud slots overlapped by ten minutes, so attending all three meant missing a little of one of them.